**Say a metric slips just 1.1% year over year. My guess is the S&P Global earnings preview still colors it red. True?**

True. The `earnings-preview-single` skill makes color-coding in its Consensus Estimates Table strictly mechanical, and the sign of the y/y (year-over-year) change alone picks the CSS class:

- A negative value gets `class="neg"`, which is red.
- A positive value gets `class="pos"`, which is green.
- A zero or N/A value gets `class="neutral"`.

Claude is told not to override the class based on interpretation. The skill uses your very case as its example: "A -1.1% is ALWAYS red, even if the decline is small."